**Q: Wait, the Compliance API's settings response includes our API keys? Does that mean anyone who can call it sees the actual secrets?**

No. The effective organization settings response never returns a Compliance Access Key's secret value. Each entry in `api_keys` describes the key with eight fields:

```json
{
  "type": "compliance_api_key",
  "id": "apikey_01Hx7k2mP9nQ4rS6tU8vW0xY",
  "name": "Compliance Export Key",
  "scopes": ["read:compliance_activities", "read:compliance_org_data"],
  "is_active": true,
  "created_at": "2026-03-14T09:30:00Z",
  "created_by_id": "user_01Jz3a4bC5dE6fG7hI8jK9lM",
  "expires_at": null
}
```

A caller learns the key's `type`, `id`, `name`, and `scopes`, whether it is active (`is_active`), and its `created_at` and `expires_at` timestamps. `created_by_id` holds the ID of the user who created the key, or `null`, so handle the empty case in your code.